`security unlock-keychain` unlocks the macOS login Keychain so that Claude Code can write credentials to it again:

```bash
security unlock-keychain ~/Library/Keychains/login.keychain-db
```

Enter your Keychain password when asked, then rerun `claude doctor`. A successful unlock removes the `macOS Keychain is not writable` warning from the report. If unlocking doesn't help, open Keychain Access, select the `login` keychain, and choose Edit > Change Password for Keychain "login" to resync it with your account password.